**Our captured sessions include long answers and lots of tool calls. Will replaying them for the preserved thinking check regenerate all that output and rerun the tools?**

No on both counts. `/claude-api preserved-thinking-migration`, a `claude-api` skill subcommand, replays your multi-turn sessions to see where edits to the `system` prompt, `tools`, or earlier messages cause `thinking` blocks to be lost. Every replay asks for just a few output tokens, and it sets `tool_choice` to `none`, which means no tool executes.

Small output doesn't make the replays free. Each one is a real Messages API request charged at the model's normal rates. Before any are sent, the skill states what they will cost and asks you to approve.